**Q: Zoom Video SDK on Windows: how do I get a participant's video into my window?**

Go through that participant's video canvas. Each user object (`IZoomVideoSDKUser`) gives you its canvas through `GetVideoCanvas()`, and subscribing to the canvas with a view is how your app receives that user's video:

```cpp
user->GetVideoCanvas()->subscribeWithView(hwnd, aspect, resolution);
```

The call takes three arguments, named `hwnd`, `aspect` and `resolution` in the video-sdk skill of the partner-built Zoom plugin (part of Anthropic's knowledge-work-plugins repository). The skill advises making the call once the user's video is ready, in the `onUserVideoStatusChanged` delegate callback, because subscribing in `onUserJoin` comes too early and produces an error.